An analytics assistant built on Claude Platform may reason through several steps before it gives a conclusion, and its user may want to see where that reasoning is heading. The application can meet this need by rendering the thinking summary as it comes in and placing the final answer after it. Anthropic covers this approach in an example named "Streaming thinking summaries". Showing the summary does not change the bill, because the full thinking is charged under every `display` value.